**Is `eager_input_streaming` a niche option for huge payloads, or should I be turning it on routinely in Claude API requests?**

Treat it as the default for streaming. When a request is streamed and defines user-defined tools (your own client tools), set `eager_input_streaming: true` on each of those tools. The flag makes tool input stream as it is generated, where the API would otherwise buffer and validate each parameter first.

A request counts as streamed if you use `client.messages.stream(...)`, pass `stream=True`, or run the SDK tool runner (beta) with streaming on. The rule doesn't depend on payload size, and it applies tool by tool, so three custom tools means setting it three times. Leave it off if your client has no way to handle invalid JSON.